**The context field on a citable document**

`context` is a field on a document block in the Claude API citations feature. It holds additional information about the document, which Claude can use when generating its response. Its content is not available for citation, so it won't be cited. In this Python example, `article_text` is the citable text and `note` is the extra information:

```python
document = {
    "type": "document",
    "source": {"type": "text", "media_type": "text/plain", "data": article_text},
    "title": "Loyalty Program Details",
    "context": note,
    "citations": {"enabled": True},
}
```